Staff at a veterinary clinic sometimes know a pet's record number and sometimes only its name. Oren, their part-time developer, built two near-identical lookup tools, one for each case, and would like to see how a single tool could cover both.

A working example exists among the demo tools for Model Context Protocol (MCP) proposal SEP-2106 (created 2026-01-06). The tool `find-by-id-or-name`, added to the `everything` server, demonstrates flexible input patterns by accepting either `id` or `name`. He can find it in the npm package `@olaservo/mcp-server-everything-sep834@1.1.0-sep834.1`.

SEP-2106 keeps `type: "object"` required in `inputSchema`, the schema for a tool's arguments, while allowing additional JSON Schema properties such as `anyOf`, `oneOf` and `allOf`. Oren should remember that clients predating the proposal may fail to validate an `inputSchema` using keywords beyond `type`, `properties` and `required`.